# Troubleshooting: my Claude Code mod shows nothing

**Symptom:** A mod (a plugin whose JavaScript or TypeScript hooks run inside Claude Code) is installed, but its pane or band doesn't appear.

Start with where you are running Claude Code, because running hooks and showing drawings are separate things.

**You used `claude -p` or the Agent SDK.** The hooks run, but nothing the mod draws is displayed. This is expected.

**You connected through Remote Control from claude.ai or the mobile app.** The hooks run in the session on your machine, so look at the terminal on that machine for the drawing.

**You're in a WSL session in the Desktop app.** The mod isn't running at all, because plugins aren't available in WSL sessions.

**You're in an SSH session in the Desktop app.** A mod installed only on your computer doesn't run, because Desktop doesn't copy its hooks to the remote machine.

**You're in a cloud session.** Hooks run only for a plugin that reaches the cloud session. Drawings show in the Desktop app and at claude.ai/code, for sessions started from either one or with `claude --cloud`. `Image`, `Client`, and terminal-only elements never appear there. If your organization uses the unified HIPAA configuration, cloud sessions show no mod drawings.

**You're in a self-hosted environment.** Run Claude Code v2.1.326 or later in that environment.

**None of these apply.** Hooks run and drawings show with `claude` in a terminal, including an editor's integrated terminal and the JetBrains plugin. Both also work in the Desktop app's Code tab outside WSL and SSH sessions, except for elements marked terminal-only, and in the VS Code extension's chat panel, subject to extension version requirements and limits. In a terminal session, run `/plugin` and check that the line under the tabs names your mod.